**`metadata.version` for mapped Security posture events: do I put whatever OCSF release is newest?**

No. Set it to the constant `1.6.0` on every event. Anthropic's mapping from Compliance API Security posture activities to the Open Cybersecurity Schema Framework (OCSF) is written for OCSF 1.6.0, and no activity field feeds this attribute.

```json
{ "metadata": { "version": "1.6.0" } }
```

If your validator runs against some other OCSF version, go through the mapped attributes and check each against that version. Some do differ: `metadata.uid` has another meaning in OCSF 1.7.0, and OCSF 1.9.0 deprecates `actor.app_name`.